**Q: After upgrading the TypeScript Agent SDK, I get a warning about `canUseTool`. I also set `allowedTools`. I assumed the callback always sees every tool call, so why the complaint?**

That assumption is the thing the warning corrects. In the Claude Agent SDK for TypeScript, `allowedTools` and `bypassPermissions` shadow the `canUseTool` permission callback, so you can't count on the callback making every permission decision when either one is configured alongside it.

Version 0.3.198 added a runtime warning for exactly these combinations: `canUseTool` together with `allowedTools`, or `canUseTool` together with `bypassPermissions`. Your configuration matches the first one. If you want your callback to be the place where permission decisions happen, review whether your session should also set `allowedTools` or use `bypassPermissions`.